The maintainer of a repository with many subfolders wonders which folder gets inspected when Claude changes directory and deletes something in one command. A preview of the wrong folder would be useless to him.

Blast Radius, the Claude Code mod that previews risky shell commands, follows `cd`, `pushd`, `popd` and `git -C` when they appear on the same command line. For `cd dir && rm -rf build`, it measures inside `dir`. When the line doesn't move anywhere, it starts from the session's working folder.

Two cases can't be measured: `cd -`, and a folder that doesn't exist. The command isn't waved through in those cases. The pane says that it can't measure, and the mod still holds the command, so the maintainer has to choose Proceed or Cancel without a file list.